**Q: How picky is Claude Code's telemetry mod about property key spelling? Would `costUSD` pass?**

`costUSD` passes. In the `telemetry` mod, a property key, and a member of a Choice (a string named with the list it is chosen from), is a lowercase token or camelCase or PascalCase words, sent as spelled. It may hold letters and `_`, at most one abbreviation of up to four letters, and one number of up to two digits placed after a lowercase letter. Other text with a capital is refused, and so are `pluginId` and a repeated key, in any case. The key of a Choice is stricter: lowercase or plain camelCase, and never a respelling of a key the CLI reads by one spelling, such as `modelId`.